**Top-N rankings of user activity**

Sorting Claude Enterprise users by a metric puts the highest values first without any extra setting, because the direction defaults to `desc` once `order_by` names a metric. The endpoint's own sort column, `email_address`, runs `asc` by default. Either default can be overridden with the `order` parameter, which accepts `asc` or `desc` and acts on the default sort field if `order_by` is absent, though that form returns 400 alongside `group_by[]`. It belongs to the Claude API's beta List User Activity endpoint, `GET /v1/organizations/analytics/users`, which requires the `read:analytics` scope.